**Anonymous mode and authentication in Reddit MCP Buddy: a comparison**

The Claude marketplace listing for Reddit MCP Buddy, a plugin for using Reddit inside Claude Desktop, mentions two ways of running it. Each comes with its own claim, and the two claims are easy to blur together.

*Anonymous mode.* This is the mode behind the heading "No API Keys Required." According to the listing, the plugin works instantly in anonymous mode, and it requires zero configuration. The listing gives no requests-per-minute figure for this mode.

*With authentication.* Under the heading "Rate Limit Optimized," the listing states "Up to 100 requests/minute with authentication." A rate limit is a cap on the number of requests allowed in a given period. The figure of 100 is a maximum, and it is conditional on authenticating, so it should not be read as the rate for keyless, anonymous use.

*Claims tied to neither mode.* Two further points in the listing carry no condition about authentication. "Smart Caching" is described as fast responses through intelligent caching, where caching means keeping fetched results for reuse. "Clean Data" is described as "Only real Reddit data, no fake metrics."

Read together, the listing attaches the instant, keyless start to anonymous mode and the 100-per-minute ceiling to authenticated use, while caching and data quality are presented as general properties of the plugin.